**`platform_spend_limit_alert_emails_updated`**

The Claude Compliance API activity `platform_spend_limit_alert_emails_updated`, returned by `GET /v1/compliance/activities`, records that an organization's spend limit alert email addresses and role targets were updated. `alert_emails` holds the updated list of alert email addresses, and `alerted_roles` holds the updated list of alerted roles. Each is an array of strings that is optional and nullable, so either field may be missing or null on a record.